**`failed` results as a stand-in for tool withdrawal**

A `failed` result is the way to turn Claude away from a custom tool on a model that lacks mid-conversation tool changes. In a Claude Messages API conversation with async tools, answer each further call to the tool with a `failed` result saying that the tool is no longer available. Where the model does have mid-conversation tool changes, which are in beta, use a `tool_removal` block to withdraw the tool and keep its definition in place.